Granting Anthropic access to an Azure Key Vault key from the Azure CLI requires the object ID of Anthropic's service principal. In the setup for Claude's customer-managed encryption keys (CMEK), that value is the `id` field. A tenant without the principal gets it from the output of `az ad sp create --id 8635ae1a-3e5d-44e8-a4ed-e0f614466f87`. An "already exists" error means that the principal is present, and `az ad sp show` looks it up:

```bash
az ad sp show --id 8635ae1a-3e5d-44e8-a4ed-e0f614466f87 --query id -o tsv
```